**Parallel API calls and the one-minute summary**

Parallel API calls are summarization requests sent to Claude at the same time instead of one after another. They matter for large legal collections because Claude might need up to a minute to generate a summary of a long document with a large number of tokens. Running such requests in parallel allows the whole set to complete in a reasonable timeframe. The number cannot grow without bound, as Anthropic's rate limits determine the maximum number of API calls that can be performed in parallel.